**Temperature units and data source in Claude's weather display**

Claude's weather display, the widget that shows current conditions and forecasts in the Claude apps, picks the temperature unit automatically. Locations in the US are shown in Fahrenheit, and locations everywhere else are shown in Celsius. The weather data is powered by Google Maps. The visual display is available on web and desktop and requires web search to be enabled, while Claude for iOS and Android gives weather information as text.